**The two sponsorship paths in SEP-3398**

SEP-3398 (Release Cycle Updates), accepted for the Model Context Protocol (MCP) on 2026-10-14, treats proposals differently at the start depending on who sponsors them. Working Group-sponsored proposals gain a group approval stage. Proposals sponsored by the Core Maintainer group may proceed directly to upstream submission. Both paths then use a seasonal Core Maintainer review window, and the named sponsor preserves accountability for status and implementation duties.